The handler in a travel site's hotel-review summarizer raises an exception on any ending it doesn't know, which would leave a job marked "in progress" forever. The endings come from Claude Managed Agents (beta), where a workflow run (one execution of an agent-written program that runs many agents) closes with a `workflow_run.status_ended` event holding a `result`.

A client needs two fallbacks. An unrecognized `result.type` is a run that ended some other way. An unrecognized `error.type` is still an error. This Python function works on the event's parsed JSON:

```python
def label(result):
    if result["type"] in ("completed", "stopped"):
        return result["type"]
    if result["type"] == "error":
        return "error: " + result["error"]["type"]
    return "ended some other way"
```

Every branch treats the run as ended, because `workflow_run.status_ended` is always a run's last `workflow_run.*` event.